A product manager at an online music school hands her Linux developer a wish list of eight features and asks whether Zoom's toolkit has something for each. The Zoom Video SDK for Linux puts such features in helper classes, one per area, and the Zoom plugin's API reference maps them out.

Audio controls are in `IZoomVideoSDKAudioHelper`, and video and camera controls are in `IZoomVideoSDKVideoHelper`. Screen sharing belongs to `IZoomVideoSDKShareHelper` and chat messaging to `IZoomVideoSDKChatHelper`. For saving lessons, `IZoomVideoSDKRecordingHelper` covers cloud recording. For sending a recital to an outside audience, `IZoomVideoSDKLiveStreamHelper` covers live streaming over RTMP. Turning speech into text as it happens falls to `IZoomVideoSDKLiveTranscriptionHelper`, the live transcription helper, and calling out to a telephone falls to `IZoomVideoSDKPhoneHelper`, which provides phone dial-out. The developer can write one class name beside each of the eight items.